Claude Cowork is now integrated with chat within Claude.ai, according to Anthropic's Claude product overview page, which answers the question "What happened to Claude Cowork?" Anthropic says everything is where users left it. That covers their chats, projects, artifacts, connectors and skills, so a person can open the app and pick up where they stopped.